How many files does a Claude Managed Agents setup with `ant apply` need? Every agent needs one whose frontmatter carries `name`, `model`, `tools`, `mcp_servers` and `skills` above a system prompt body: `agents/<name>.md`. A new sandbox configuration adds `environments/<name>.yaml`, while reusing an existing one adds no file, since writing it would produce a second environment. The existing `env_...` ID goes wherever an environment is named. An agent that runs on a schedule also needs a deployment (beta), written as `deployments/<name>.md`.